To keep low-confidence findings out of a pull request review, each issue receives its own independent score between 0 and 100, and anything under the threshold is removed. That threshold defaults to 80. The strength of the evidence and its verification are both considered in the score, and an issue raised under a CLAUDE.md guideline file is checked to confirm that the guideline mentions it explicitly. Anthropic's Code Review Plugin applies this scoring system in its `/code-review` command.